Creating a temporary JSON file for three small values feels excessive to the developer of an elevator-maintenance scheduler, who only wants to start a session with a title, an environment and an agent.

Flags on the `ant` CLI are meant for scalar fields and short structured values. A scalar field maps directly to a flag, like `--title` or `--environment-id`. A structured field accepts strict JSON or a relaxed YAML-like syntax, with unquoted keys and optional quotes around strings. Sessions are in beta, hence the `beta:` prefix:

```bash
ant beta:sessions create \
  --agent '{type: agent, id: agent_011CYm1BLqPXpQRk5khsSXrs, version: 1}' \
  --environment-id env_01595EKxaaTTGwwY3kyXdtbs \
  --title "CLI docs test session"
```

The value in `--model '{id: claude-opus-5-6}'` uses the same relaxed form. For arrays, repeat a repeatable flag: each `--tool` or `--event` appends one element.